**Automating the add-and-attach stage for an Azure CMEK key**

An administrator who would rather run a script than click through dialogs has that option on Claude Platform. After the Azure Key Vault key, the service principal and the role assignment are in place, the key has to be added in Claude and attached to a workspace, an irreversible step. The Claude Console handles this interactively for customer-managed encryption keys (CMEK). For doing it from a script instead, use the Admin API.